A chief of staff wants the ten most-invoked skills for a leadership slide. The intern helping him has been downloading every row and sorting in a spreadsheet.

The Claude API's Get Skill Usage endpoint (Claude Enterprise plan, API key with `read:analytics`) can rank on its own with `order_by`:

```
GET /v1/organizations/analytics/skills?order_by=invocation_count&limit=10
```

Accepted sort fields are `skill_name`, which is the default, `attributed_list_price`, `distinct_user_count`, `estimated_overage_spend` and `invocation_count`. Any other value returns 400. There is one restriction the intern will meet if asked for a per-team version: sending `order_by`, or `order` without `order_by`, returns 400 when the request also has `group_by[]` or a filter on `product`, `rbac_group_id` or `user_id`. Those cuts still need sorting after download.